Teachers can practice AI skills on something they need for a real upcoming lesson: a leveled text, a math station, a practice set, a visual support, a center activity or a read-aloud with discussion questions. Those who want to go further can build the revised material into a lesson guide, center, project or worksheet of student-facing quality, complete with clear directions, objectives, scaffolds and a check for understanding. They repeat the Description-Discernment loop of prompting and judging until they would stand behind it. That is the stretch goal of the "Differentiated materials challenge" in Claude Academy's "AI Fluency for K-12 Educators" course.